The Roles table under Zoom Account, in the granular scopes reference of the Zoom plugin (anthropics/knowledge-work-plugins, `partner-built/zoom-plugin`), gives each of its eight endpoints three OAuth scope variants. One has no suffix, one ends in `:admin` and one ends in `:master`. The List roles endpoint shows the pattern:

```
role:read:list_roles
role:read:list_roles:admin
role:read:list_roles:master
```

The other seven Roles endpoints, including Create a role and Assign a role, follow the same three-way layout.